Handed a blank alert editor, an engineer at a recruiting-software company has one afternoon to decide which changes to security sign-offs in the company's Claude organization deserve a notification.

Anthropic's five sample attestation rules for Security posture on Claude Platform give him a list to start from. They run in a SIEM (security information and event management system) over stored Compliance API Activity Feed activities, and they alert on:

- a risk that someone accepted
- a control attested as Failed
- an attestation changed by someone outside an allowlist
- many attestation changes made by one person
- an attestation that ended automatically

All five read the same activity type, so each query opens with one shared line:

```sql
type == "org_security_control_attestation_updated"
```

The conditions after that line differ by rule and test fields such as `status`, `action`, `actor.type` and `actor.user_id`.